**A 400 when adding a tool partway through a threaded conversation**

Including `tools` alongside `"thread": {"type": "continue", ...}` gets a 400 from the Claude Messages API, even if the value is `null`. That rule of message threads (beta header `message-threads-2026-08-12`) matters to anyone planning async tools: definitions have to travel with the request that sends `"thread": {"type": "create"}`. Among them is the async tools' wait tool, which must be present in that opening request.